**Q: My Slack app has two scopes, `channels:read` and `chat:write`. Do I call `scope` twice or pass a list when setting up refresh on a new Managed Agents credential in Java?**

Neither. Put both scopes in a single string with a space between them. The `scope` method belongs to the `refresh` block of a new MCP OAuth credential in a Claude Managed Agents vault, built in the Anthropic Java SDK with `BetaManagedAgentsMcpOAuthRefreshParams`:

```java
BetaManagedAgentsMcpOAuthRefreshParams.builder()
    .tokenEndpoint("https://slack.com/api/oauth.v2.access")
    .clientId("1234567890.0987654321")
    .scope("channels:read chat:write")
    .refreshToken("xoxe-1-...")
    .clientSecretPostTokenEndpointAuth("abc123...")
    .build()
```

Alongside the scopes, the block holds the OAuth token endpoint, the client ID, the refresh token and the client secret. Hand the built object to `.refresh(...)` on `BetaManagedAgentsMcpOAuthCreateParams.builder()`, which becomes the `auth` for the beta call `client.beta().vaults().credentials().create(...)`.